A quality checklist tailored to one kind of work needs the author's input first. Claude can gather it with one round of four or five brief questions on the deliverable and its audience, the marks of a great version, typical failures, and the most embarrassing possible mistake, and by reading a good example if one is offered. The result is five to eight work-specific questions led by the most important, with no invented rules, thresholds, or numbers. This is the sequence set out in Anthropic's sample prompt for a reusable QA-check skill, in its report on how people check Claude's work.